**Access token boundaries for `wag` credentials**

Access tokens obtained through a `wag` credential (workload authorization grant, beta) are divided by agent and by credential in Claude Managed Agents. A different agent means a different token, and so does a different credential. A different session does not: all sessions for a single agent that use the credential share its token. Inline agents and outcome evaluations use the token belonging to the session's agent.